**Memo to product: what the mid-job chat feature can and can't promise**

You asked which claims we can put in the help text for chatting with an agent during a long report-generation job. We build on Claude Managed Agents, a beta that needs the header `managed-agents-2026-04-01`, using async tools. Given a session and our client answering its tool calls, we can message the agent, ask for a report, stop work early and reconnect while the agent's scripts and calls are open.

*"Ask a question at any point and get an instant answer."* Drop "instant answer". The agent might respond before its scripts finish, or read the question later, or hold its reply until a script produces output. If it starts a script or a wait in that same response, the reply might never reach us as an `agent.message` event, and we would have nothing to display.

*"The agent follows our tool's progress live."* Not through the tool call. Each call has exactly one result, so a running custom tool has no way to stream progress. We can send the agent a message with an update. The primary thread reads it, including when a subagent made the call.

*"Tell the agent to cancel just one part."* Describe this as a request. The agent can list the primary thread's open scripts and end one, and the server then closes that script's open calls. Our client asks through a `user.message`, and the agent might not act on it. For a stop that has to happen, we send `user.interrupt`, which ends every open script on the threads it reaches and closes their open calls.